**Knowing when Claude Code bills a Claude Console organization**

If a claude.ai login ends, Claude Code may keep going on a different sign-in, one that charges usage to your Claude Console organization. Version 2.1.319 introduced a warning for that moment. It also introduced a startup line stating which Console organization is billed, shown in a case where that other sign-in is in use. The sign-in concerned in both notices is the one from `ant auth login`.